Changing a Slack channel's default model, or the repositories, connections, and plugins Claude uses there, can be done starting from the channel itself. In Claude Tag, the people who can do this through the **Configure** link at the bottom of a Claude reply are channel managers, and each one can do it for their assigned channels. Other members use the same link for instructions and automatic replies, unless an admin restricts editing.